# Code review: the `contents` of an MCP App download request

**Change under review:** a TypeScript MCP App, rendered in Claude, exports a chart image with `app.downloadFile` from `@modelcontextprotocol/ext-apps`. The submitted request has a `uri` of `file:///sales%20chart`, puts a full `data:` URL in `blob`, and adds a `resource_link` item that points to the underlying data.

**1. `blob` encoding.** Binary data belongs in `blob`, so the field is right. The value must be standard base64 with no `data:` prefix, so strip the prefix. Text content goes in the `text` field instead.

**2. Missing extension.** The saved file takes its name from the last path segment of `uri`. End the `uri` with both a name and an extension, as in `file:///report.csv`.

**3. Percent-encoding.** `%20` won't turn into a space, because percent-encoding isn't decoded. Write a literal space. The `%` would be replaced with `_`, as are characters such as `:`, `"`, `*`, `<`, `>`, `|`, `~` and `\`.

**4. The link item.** Remove it. Claude doesn't fetch `resource_link` items for the view (the rendered instance of the app's UI). A request that has only such items is refused, and one that mixes them with files can be refused too. Send the data itself as a second file.

The revised call, where `pngBase64` holds plain base64 and `csvText` holds a string:

```ts
const { isError } = await app.downloadFile({
  contents: [
    {
      type: "resource",
      resource: {
        uri: "file:///sales chart.png",
        mimeType: "image/png",
        blob: pngBase64
      }
    },
    {
      type: "resource",
      resource: {
        uri: "file:///report.csv",
        mimeType: "text/csv",
        text: csvText
      }
    }
  ]
});
```